**Q: I'm new to Zoom's permissions. What would an app request in order to submit a data export or deletion request, and could it also back out of a deletion?**

The permission is the Zoom Account classic OAuth scope `data_request:write:admin`, which allows creation and modification of data requests. The Zoom plugin for Claude in anthropics/knowledge-work-plugins lists five APIs for it in its classic scopes reference. Two are specific to the write scope: Create data (export/deletion) request, and Cancel data deletion request, so backing out of a deletion request is covered. The other three are the same ones that `data_request:read:admin` offers: getting the download link for a data access request file, listing data request history, and listing downloadable files for an export data request.